Integration catalogs, integration errors and integration statistics each appear in the tool names of a privacy plugin for Claude. Two tools name catalogs: `fetch_integration_catalog` and `fetch_configured_integration_catalog`. Another pair, `fetch_available_integrations` and `fetch_my_integrations`, names the integrations themselves. Errors appear in `fetch_integration_errors`, and statistics appear in `fetch_privacy_request_integration_stats`. These six integration tools belong to the DataGrail plugin in the Claude marketplace.